**Making the saved file match the scanned text**

An invisible character in a script can go unseen by a model while still affecting the program that executes the script, because programs act on each character in a file. Claude Desktop on third-party (3P) handles this by stripping or substituting such characters before the model reads anything, and by storing exactly the text that it sent. This step belongs to skill scanning, and it explains why the text files of a skill or plugin come out changed after a **Pass** or **Caution** result.